Tuan Banda, a freelance video editor, asked a friend whether AI gatherings were all lectures for programmers. The Claude Community Events listed on Anthropic's Claude Community page came in several formats. Barcelona had a Claude Coworking Day and a Claude & Coffee (Women in Tech) / Holiday Edition. Kagoshima and Sendai each had a Claude Meetup, and Fukuoka had a Claude Demo Night. In India, Bhopal had a Claude Workshop called "Claude AI for Creators and Filmmakers," and Bangalore had Claude for Everyone. Halifax had a workshop titled "Make More Time To Be Human Using Claude." For someone in Tuan's line of work, the Bhopal workshop for creators and filmmakers was the closest match. Claude Community Ambassadors host these events.